Diagnosing a `400` from an attach or detach request in the Claude Tag API (beta, Claude Enterprise organizations only) can start with both sides of the attachment. The Bundle may be the cause: the API refuses these requests for the on-call Bundle. The destination may be the cause instead, since the API also refuses them for any Slack channel or Slack workspace that is managed by an on-call setup.